# How to Send a Per-Turn Reminder Under Preserved Thinking

Agent harnesses on the Claude API often nudge the model with a short reminder on each turn. Preserved thinking constrains how this is done, because a replayed `thinking` block must pass a prefix check confirming that the conversation ahead of it has not been edited.

**Avoid inject-then-strip.** A helper that adds a text block to a user turn and deletes it on the next request is editing history. Adding such a block to an old turn after the fact is an edit too. The API's diagnosis reports these as `reminder_stripped`, `history_block_stripped` or `block_inserted`, with the kind `blocks_removed` or `blocks_inserted`. Regex strips of reminder tags are a common origin.

**Step 1: choose the form.** With the beta that supports it, use a turn-scoped system message, which is a `role: "system"` message carrying `clear_at: "next_user_message"`. Without that beta, use a plain text block.

**Step 2: place it after the tool results.** The system message is appended after them. The text block goes after the `tool_result` blocks.

**Step 3: leave it there.** Every earlier copy stays in the history on later requests, whichever form you picked.

**Step 4: adjust the frequency for the model.** On Claude Sonnet 5.5, send neither form after every tool result.

**Step 5: store the system messages.** Check that your transcript store keeps mid-conversation `role: "system"` messages and replays them verbatim. Re-rendering one in place is diagnosed as `system_block_rerendered`, and losing several is diagnosed as `system_blocks_stripped`. The second case turns up when a sub-agent transcript is replayed without its system messages.